Austin Lau, growth marketing lead at Anthropic, described his Google Search Console reporting in the June 3, 2026 article "Best practices for getting started with Claude Cowork." He gives Claude context on what to focus on: a comparison of the last seven days with the prior seven, a filter for specific countries only, flags on anything that moved meaningfully, and a write-up in the template he wants. Once the report comes back, Lau can tweak anything in it or ask Claude follow-up questions.